The data preparation reference in the scvi-tools skill of Anthropic's Bio-Research plugin names two places to look for raw counts when the matrix `adata.X` of an AnnData object appears normalized. If `adata.raw` exists, the object is replaced with the raw version. Otherwise a layer called `counts` may exist in `adata.layers`, and that layer is then specified in `setup_anndata`.

```python
if hasattr(adata, 'raw') and adata.raw is not None:
    print("Found adata.raw")
    adata = adata.raw.to_adata()

if 'counts' in adata.layers:
    print("Found counts layer")
```